**Q: I just created the workspace we'll use for Enterprise Frontier Safeguards but haven't picked storage yet. Okay to fire off a quick hello-world call to see that it works?**

Hold off. On Claude Models on Google Cloud (Anthropic managed), a workspace created for Enterprise Frontier Safeguards (EFS, in beta) should get no requests until you reach the stage where you check your setup. First select the **Enterprise Frontier Safeguards** card, your bucket under both storage settings, and your key if you use one, and then save.

Your hello-world call belongs in the check that follows. Even then, send only test requests with no sensitive data at first, because Sealed Safety Data might go to Anthropic-managed storage until your bucket selection takes effect.